**Q: I saw something called Breezing in the Claude marketplace. What is it, and who is it for?**

Breezing is crypto accounting software for accountants, finance teams and Web3 businesses. In the Claude marketplace it is listed as a connector for categorizing, reconciling and booking crypto in your ledger. Its listing describes importing transactions from blockchains and exchanges, pricing them in your base currency, and booking journals to Xero, QuickBooks Online and Bexio. Once the connector is added, Claude can work with that data: it can list wallets and transactions, assign accounts from your chart of accounts, and generate reports. It is a bookkeeping tool, and the connector cannot move funds.